**Q: Is it true that Python toml 0.10.2 writes broken output for nested inline tables, and that the rulebook-based TypeScript port copied the breakage?**

Yes on both counts, according to the run1-toml difference report in Anthropic's code-migration-kit-with-claude-code repository. It verified that the Python library puts a newline inside the inline table:

```
t = { a = { x = 1 }\n, b = 2 }
```

Translation A, which followed the rulebook, ported the code 1:1 and reproduced that invalid output. Translation B, the scratch baseline, had `dumpInlineTable` return `{ ... }` without the newline, which is valid TOML. The report ruled "rulebook right" under rulebook section S0's posture of "translating, not improving": port bug-for-bug first and fix after parity (Amendment 1). It also noted that B's output is what the library should do.